In CI, a container or another isolated environment where nothing important is within the agent's reach, a Claude Agent SDK agent can skip approval for its tool calls. The permission mode for this is `"bypassPermissions"` (`permissionMode` in TypeScript, `permission_mode` in Python), and it should not be used anywhere else. The `allowedTools` list, which auto-approves the tools it names, places no limit here, since unlisted tools run without approval too. A small set of calls continues to reach the `canUseTool` callback. Starting the agent as root on macOS or Linux leads to a startup failure in this mode, so pick a non-root user.